`POST /rest/agile/1.0/sprint/{id}/issue` moves issues into a sprint in Jira Cloud's Agile API. The body is an `issues` array of issue keys, and the jira-api skill in Anthropic's claude-tag-plugins repository gives the maximum as 50 per request. Its counterpart, `POST /rest/agile/1.0/backlog/issue`, also takes an `issues` list and moves those issues to the backlog.

```
POST /rest/agile/1.0/sprint/{id}/issue
{"issues":["PROJ-1","PROJ-2"]}

POST /rest/agile/1.0/backlog/issue
{"issues":[...]}
```